Tracking down the definition of a function, or every place that calls it, gets expensive as a repository grows: Claude Code may run grep repeatedly and open file after file. A language server can answer these questions directly. To give Claude that access, install a code intelligence plugin, which lets it go to definitions, look up references, and see type errors instead of searching through the tree. The matching language server binary must be present on your machine.